**`DescribeStatement` status and errors**

`DescribeStatement` is the Amazon Redshift Data API action that reports on a submitted statement. Its request holds only the statement's ID:

```json
{"Id": "..."}
```

The `Status` in the response moves from `SUBMITTED` to `PICKED` to `STARTED`, then ends in one of `FINISHED`, `FAILED` or `ABORTED`. The `Error` field is empty on success and carries the SQL error message when the status is `FAILED`. This lifecycle is set out in the redshift-api skill of Anthropic's claude-tag-plugins repository.